**Q: New to this. When people talk about "routing" a request with Claude, what happens step by step?**

A routing workflow runs in two steps.

1. **Categorization.** Your application sends the user's input to Claude with a request to classify it into one of the categories you defined in advance.
2. **Specialized processing.** Your application uses the category Claude returned to select the appropriate prompt template, and that template is used to generate the content.

In a video script tool, for example, the first step asks Claude which genre a user's topic belongs to, such as Educational or Comedy. The second step generates the script with the prompt template written for that genre.